**Q: Can a Claude Code hook rewrite or hide what Claude prints on screen?**

Yes, through the `MessageDisplay` hook event. Claude Code 2.1.152, released on May 27, 2026, added this event so that hooks can act on assistant message text as it is displayed.

A hook attached to `MessageDisplay` can do two things with that text. It can transform it, so that what appears differs from what the assistant wrote, or it can hide it. "Assistant message text" here means the text of Claude's replies. To confirm that your installation is 2.1.152 or newer, run `claude --version` in your terminal.